On a museum's ticket page, visitors keep tapping a photo that is not a link, and two buttons sit close together over a banner. The designer, Lucas, has two kinds of click views in Microsoft Clarity and is unsure how to read one against the other.

The Clarity Insights Skills - Automations.app plugin on the Claude marketplace contains `clarity-element-area-disambiguation` for this. The skill interprets element-based Clarity click maps versus area maps. It does so for four concerns: tap-target hierarchy, nonlink clicks, overlapping components and competing CTAs (calls to action). Lucas's page raises three of them. The taps on the photo are nonlink clicks, the buttons laid over the banner are overlapping components, and the two neighboring buttons are competing CTAs.